**Which admin role can disable the Compliance API under Enterprise Frontier Safeguards?**

*I'm an organization admin in Claude Console and can't switch it off. I assume that I need someone with a higher role?*

A different role inside your organization isn't the fix. A Claude Console organization with Enterprise Frontier Safeguards (EFS) can't turn off Anthropic's Compliance API itself, because two features need it: Safety Cases and Access Transparency.

For a linked Claude Console organization (one that sits under a Claude Enterprise parent) that accepted the EFS and Enterprise Data Controls terms, the **Compliance API** toggle on the Compliance page in the Claude Console appears locked on. Turning the Compliance API off for the parent leaves it on there too. To ask about turning it off, contact your Anthropic account team or Anthropic support at https://support.claude.com.